A consulting firm wants its research team to try the new version of projects in Claude before everyone else does. Tomás, who invites and removes members there, finds the right settings page but can't change anything on it.

On the Claude Enterprise plan, the Projects page in Organization settings is where the new version of projects is turned on or off and where you choose which roles can use it. A custom role needs Owner access (Manage) for this page. Admins, and custom roles that can manage members, see it as read-only.

Owner access, in beta, gives a custom role all the admin permissions of an Owner. It is turned on under Organization settings > Roles, on the role's Permissions tab, followed by "Save role." It applies to Tomás only if his role is set to "Custom" and he belongs to a group assigned to that role.